**Troubleshooting the setup of a measured latency search for Claude**

A measured latency search weighs many speed changes to a Claude workload on an eval. The baseline is the current setup, and a configuration is a combination of model, effort and thinking.

*The current setup does not clear the quality bar.* Make the first job finding a configuration that does clear it. Once found, that configuration takes over as the baseline for the rest of the search.

*Setting tasks aside for the final re-run leaves too few for the chosen percentile.* Reserve tasks only when both sets, the search set and the reserved set, stay large enough for that percentile. When they would not, make the final re-run a fresh pass over the same tasks, and state this in the report.

*Passes were about to run at different concurrency levels.* Pick one total concurrency and hold it for the whole search. The exception is when concurrency, or the number of items per request, is the lever under test. In that case, time the whole job at the concurrency production uses.

*Nobody has checked the eval.* An eval check comes before every search. The baseline run, which is the current setup run twice with no candidate, feeds that check and also feeds the prices in the plan.

*A rule written at the start needs to change.* Change it and put the reason beside it in the report file. Continue recording each stage's results before reading the next stage's, so that rules are not chosen to fit a result already seen.